Many sessions in a self-hosted Claude Managed Agents deployment can lose their `/workspace` files just minutes after a configuration change that follows a rollback. Picture a 7-day limit that was disabled for 10 days: a session untouched for that whole stretch is already over the limit, since disabled days are still idle days. Saving copies of wanted files beforehand protects them. The change that triggers the deletion is reapplying the idle cleanup limit.